Chart 2 is the MCP tunnel Helm chart of the research preview, and chart 3 refuses both its values and its images. This matters in Claude Enterprise when a compromised tunnel is replaced and the old tunnel's banner said "This is a beta tunnel." The old Helm values aren't reused in that case. Begin the replacement install from a new `values.yaml`, then follow the Helm setup with new tokens and a new certificate authority.